A solo developer ships one Model Context Protocol (MCP) server both as a hosted service and as a local subprocess. She keeps meeting the same friction: features designed around headers need separate handling locally, and her server checks that the same metadata matches in two places.

The MCP roadmap updated 2026-11-16 explains the cause. The 2026-07-28 release made a remote MCP server a normal HTTP workload, and MCP increasingly relies on HTTP headers and status codes to carry transport-level information. Every HTTP-native feature therefore needs a second design for stdio, the stdin/stdout transport of local servers, or it doesn't work locally. SDKs maintain two transport pipelines, and servers have to cross-validate protocol metadata duplicated across HTTP headers and message fields. The priority area HTTP-Native Transport Unification and Hardening targets this friction, though its plans may shift.